Halfway through configuring a workspace for an internal maintenance-log assistant, a developer at a rail operator hits a card labeled **Ineligible**. The first instinct is to guess at the cause and start changing settings one at a time.

Guessing isn't necessary. When the Claude Console marks a workspace's **Enterprise Frontier Safeguards** card **Ineligible**, the tooltip on that badge says why and what to do about it. Enterprise Frontier Safeguards (EFS) is in beta on Claude Platform and is turned on per workspace.

To read the explanation, open the Data retention page in the Claude Console, switch from **Organization** to the workspace at the top of the page, and view the tooltip on the **Ineligible** badge. Follow what it says before selecting storage or a key, because the card is the first selection in the setup order. Separately, the Default Workspace can never select EFS.